**Channel only and Full access in Claude Tag's guest setting**

**Channel only** and **Full access** are the two values of **How should Claude work in channels with guests** that restore Claude's replies in Slack channels with guests. **Channel only** does so with channel-only access. **Full access** does so with the full access of the scope (the channel, workspace, or **Slack** page where it is set), and only an organization Owner can choose it. Neither value lets Claude search the workspace from a channel that includes guests. Removing the guests restores search.